**When an agent can't get past its own tools**

A research agent that only searches the web, or a Chief of Staff multi-agent setup that only interacts with its own filesystem, can be powerful and still hit a serious limit: neither can act on anything beyond what its tools cover. Real tasks often involve other systems, such as a database or an API. For agents built on the Claude Agent SDK, the way past this limit is to connect MCP servers, which implement the Model Context Protocol, an open-source standard for AI-tool integrations.